To have `claude-opus-5-6` summarize a PDF that was uploaded earlier with `client.files.upload`, put the file reference and the request text together in a single user message. The Claude Files API is out of beta, so on Anthropic Ruby SDK 1.64.0 or later the request goes through the ordinary `client.messages.create`, here with `max_tokens` set to 16000.

```ruby
content = [
  { type: "document", source: { type: "file", file_id: file.id } },
  { type: "text", text: "Summarize this document." }
]

message = client.messages.create(
  model: :"claude-opus-5-6",
  max_tokens: 16000,
  messages: [{ role: "user", content: content }]
)
```